**Not asking Zoom for fresh credentials on every request**

During a code review, Mei notices that a teammate's scheduling service fetches new Zoom credentials before every single call. She wants it to reuse what it already has, without using something on the verge of expiring.

The Node.js example in the partner-built Zoom plugin's REST + webhooks chaining guide keeps the access token in an in-memory cache. When a token arrives, its expiry is stored as the current time plus `expires_in * 1000` milliseconds. The cached token is reused only until 60 seconds (60,000 ms) before that expiry; after that point, `getAccessToken` fetches a new one.

```js
const tokenCache = { accessToken: '', expiresAt: 0 };

// at the start of getAccessToken()
const now = Date.now();
if (tokenCache.accessToken && now < tokenCache.expiresAt - 60_000) {
  return tokenCache.accessToken;
}

// after a successful token exchange
tokenCache.accessToken = data.access_token;
tokenCache.expiresAt = now + data.expires_in * 1000;
```